**Reading a thread's model settings and tool permissions after archiving**

To see which model and tool settings a Managed Agents session thread (Claude API beta) was created with, read the agent snapshot that Archive Session Thread returns. In the example response, the model ID `claude-opus-5-5`, the effort `{"type": "low"}`, the speed `"standard"` and an `inference_geo` field sit together in one object, `agent.model`. The setting `"enabled": true` and the `permission_policy` `{"type": "always_ask"}` sit in `default_config`, next to a `configs` array, within an `agent.tools` entry of type `agent_toolset_20260401`.